**I assumed you send the prompt to a Managed Agents session and then start listening, like any request and response. My Java app does that and seems to miss the beginning of the agent's activity. What am I getting wrong?**

The order is backwards. A Claude Managed Agents event stream delivers only what occurs after it opens, so anything emitted between your send and your subscription never appears on it. With the Anthropic Java SDK's `client.beta()` API, call `streamStreaming` first and send the user message from inside the try block:

```java
try (var stream = client.beta().sessions().events().streamStreaming(session.id())) {
    client.beta().sessions().events().send(session.id(), EventSendParams.builder()
        .addEvent(BetaManagedAgentsUserMessageEventParams.builder()
            .addTextContent("List the failing tests")
            .build())
        .build());
    // then read events from stream
}
```

Both `EventSendParams` and `BetaManagedAgentsUserMessageEventParams` are imported from `com.anthropic.models.beta.sessions.events`.